**How to clean up a Sign in with Claude app after a developer leaves**

These steps cover a live OAuth app for Sign in with Claude (beta), managed in the Claude Console. They assume that the departing developer was a test user and had registered redirect URIs, the addresses that the browser returns to after sign-in.

1. **Look at the app's status.** The rules for redirect URI edits depend on whether a review is in progress.

2. **If nothing is in review, edit freely.** Delete the developer's leftover URIs and reorder the rest. If the replacement needs a local callback, add one on `localhost`, `127.0.0.1`, or `[::1]`. None of these edits calls for a proven domain (one that you have verified with a DNS TXT record), and none starts a review.

3. **If a review is running, confirm the homepage first.** For its duration, every redirect URI edit, a deletion or a reorder included, needs the homepage on a proven domain. A new URI that isn't local must be on a proven domain as well. The URIs that are already registered don't have to be proven.

4. **Remove the address from Test users.** The list is on the **Settings** tab. It decides who gets in whenever sign-in is limited to test users, for example after a change to the homepage's hostname. While the app is **Active** and open to any Claude user, the person can still sign in like anyone else.

5. **Allow for tokens issued earlier.** Tokens that your app holds for the removed person might keep working until they expire, so don't record the removal as having invalidated them.